**Full Go example combining programmatic tool calling and input examples**

I keep finding fragments. Could someone post a whole `Tools` list for the Claude API in Go with both features on one tool?

**Answer:** This `Tools` value for the Anthropic Go SDK declares the code execution tool first, then a custom `lookup_order` tool:

```go
Tools: []anthropic.ToolUnionParam{
    {OfCodeExecutionTool20260120: &anthropic.CodeExecutionTool20260120Param{}},
    {OfTool: &anthropic.ToolParam{
        Name:           "lookup_order",
        Description:    anthropic.String("Look up an order by id. Returns it as JSON."),
        InputSchema:    anthropic.ToolInputSchemaParam{Properties: map[string]any{"order_id": map[string]any{"type": "string"}}, Required: []string{"order_id"}},
        AllowedCallers: []string{"code_execution_20260120"},
        InputExamples:  []map[string]any{{"order_id": "A-1001"}},
    }},
},
```

`AllowedCallers` is the programmatic tool calling part and names the code execution tool. `InputExamples` gives a sample input that matches the schema's required `order_id` string. All of these types are non-beta, and no header is required.